**Producing a spreadsheet with no Office app open**

A managed-agent session with no open Office app has no live Excel workbook to drive. A spreadsheet can still be delivered in that situation by writing a .xlsx file to disk headlessly, that is, without operating a running application. The Valuation Reviewer plugin in the Claude marketplace on claude.com includes a skill meant for these sessions, and its name is `xlsx-author`.